To pick a model for writing crossword clues, a puzzle app developer wants to run the same 3,000 words through several candidates overnight at reduced cost. She has begun a spreadsheet column titled "works in bulk mode?" and plans to test each candidate just to fill it in.

The column is unnecessary. Batch processing through the Message Batches API, which handles Messages requests asynchronously at 50 percent lower cost, is available on every Claude model. Her shortlist of `claude-haiku-5-5`, `claude-sonnet-5-6`, `claude-opus-5-6` and `claude-fable-5-2` can all be batched, so the choice can rest on clue quality and price.

Individual options can still vary by model. The extended output beta (header `output-300k-2026-03-24`) is one case: on Claude Opus 5.6 and Claude Sonnet 5.6, a request for more than 128,000 output tokens fails even with that header. Short clues are nowhere near this limit.